The deployment pipeline for a property-maintenance ticket router reruns any failed step three times. That habit is wrong for one response that the step creating a workspace can return.

The step sends an Admin API Create Workspace request whose `inference_data_privacy` settings attach customer-owned storage. With Enterprise Frontier Safeguards (EFS, in beta), customer-owned storage keeps the workspace's Sealed Safety Data in the company's own Amazon S3 bucket.

If the request returns `workspace_created_incomplete`, the workspace already exists, so don't send the request again. The pipeline should stop on this code and report it, and the troubleshooting section of Manage customer-owned storage covers what comes next.

Other codes mean the opposite. With `authorization_check_unavailable`, the workspace isn't created, and the request is sent again after the number of seconds in the `Retry-After` header. The rerun logic therefore has to check the code first.